A `tool_use` block is the content block that holds a tool call in a Claude Messages API response, and in a stream it is not always the first block. In an example `get_weather` stream from `claude-opus-5`, index 0 belongs to a `text` block. That block emits `text_delta` events, closes with `content_block_stop`, and only then does the tool call open at index 1.

```sse
event: content_block_delta
data: {"type":"content_block_delta","index":0,"delta":{"type":"text_delta","text":":"}}

event: content_block_stop
data: {"type":"content_block_stop","index":0}

event: content_block_start
data: {"type":"content_block_start","index":1,"content_block":{"type":"tool_use","id":"toolu_01T1x1fJ34qAmk2tNTrN7Up6","name":"get_weather","input":{}}}
```